`Anthropic::BaseModel` is the Ruby SDK class that a developer extends to describe the JSON shape Claude should return through structured outputs on the Claude API. Each field is declared with `required`, and the class goes to `client.messages.create` under `output_config`. From that class the SDK derives a JSON schema and transforms it. The parsed reply is assigned to `parsed_output` as a typed Ruby object.

```ruby
client = Anthropic::Client.new

class ContactInfo < Anthropic::BaseModel
  required :name, String
  required :demo_requested, Anthropic::Boolean
end

message = client.messages.create(
  model: Anthropic::Model::CLAUDE_OPUS_5_6,
  max_tokens: 1024,
  messages: [{ role: "user", content: "Extract the key information: John Smith wants a demo." }],
  output_config: { format: ContactInfo }
)

puts message.parsed_output
```